**Q: I'm reading the Claude Cookbook LlamaIndex RAG notebook, and the indexing and query engine calls never mention Claude or the embedding model. Where do those get wired in?**

They are registered earlier, on LlamaIndex's `Settings` object. The Python notebook "RAG pipeline with LlamaIndex" (March 1, 2024) creates both models, then assigns them along with a chunk size of 512:

```python
from llama_index.core import Settings
from llama_index.embeddings.huggingface import HuggingFaceEmbedding
from llama_index.llms.anthropic import Anthropic

llm = Anthropic(model="claude-opus-5-5")
embed_model = HuggingFaceEmbedding(model_name="BAAI/bge-base-en-v1.5")

Settings.llm = llm
Settings.embed_model = embed_model
Settings.chunk_size = 512
```

Here `llm` is Claude Opus 5.5. These three assignments come before the data is loaded and indexed, and the notebook's later calls to `VectorStoreIndex.from_documents` and `index.as_query_engine` pass no model arguments.